**I was under the impression that the Owkin connector for Claude runs on genomic sequencing files. Have I got that right?**

That isn't how Owkin's listing describes it. The Owkin connector currently powers an agent called HistoPLUS, and the data that the listing names for it is H&E slides from the TCGA database, which places it in histopathology. In the listing's words, HistoPLUS is "an agent that transforms H&E slides from the TCGA database into granular, queryable insights." Note the word "currently": HistoPLUS is the agent that the connector powers at the time of the listing, and it is the only agent named there. Genomic sequencing files are not mentioned as an input.